**Briefing: Self-hosted environments for Claude Code**

On Aug 6, 2026, Anthropic announced self-hosted environments for Claude Code as a public beta. A self-hosted environment is infrastructure that an organization owns and uses to run Claude Code sessions, so the work happens on the organization's own compute instead of on Anthropic's infrastructure.

**What moves.** The session itself runs inside the organization's network. That places it close to three things Anthropic named in the announcement: the organization's internal services, its toolchains, and its security controls.

**What stays the same.** People begin sessions from the places they already use. A session bound for a self-hosted environment is still started from the web, from mobile, from desktop, or from a routine. Anthropic described the change as one of location: the difference is where the sessions run.

**Who could use it at announcement.** The public beta covered two plans, Team and Enterprise. Self-hosted environments were off by default, so being on an eligible plan did not mean the feature was already active. One group was excluded at that time: Anthropic said the feature was "not currently available to organizations using zero data retention."